**Where does `input_transformations` show up when streaming?**

*I send the `thinking-binding-controls-2026-08-01` beta header on streamed Messages API requests. Which event should I read the `input_transformations` array from?*

Read it first from `message_start`. Under the `thinking-binding-controls-2026-08-01` beta header, the `Message` object in that opening event of a Claude stream also carries the `input_transformations` array.

It can appear a second time. After a server-side fallback that happens mid-stream, where the model serving the response changes partway through, the final `message_delta` event carries the array again, this time with the serving model's entries. If you want the entries for the model that served the response after such a fallback, check that last `message_delta` instead of relying only on what `message_start` contained.